**We run Claude through Claude Platform on AWS. Do I need a Console Admin API key to manage workspaces from code?**

No. On Claude Platform on AWS, you send Admin API workspace management calls, such as creating, listing or archiving a workspace, to that platform's base URL and authenticate with that platform's credentials. The same rule holds for Claude Models on Google Cloud (Anthropic managed): use its base URL and its credentials.

The credentials you may have seen elsewhere, such as a Console Admin API key or an `org:admin` access token, are the route when you aren't on one of those two platforms. If you adapt a script written for that route, change both the base URL and the credentials.